# Design Note: An Inventory Table for Bedrock Memory Stores

**Goal.** Our service creates Managed Agents memory stores (named containers for agent memories) through the Claude API beta on Amazon Bedrock, and we want one local row per store.

**Input form.** The create endpoint requires a single body parameter, `name`, so that is the form's only mandatory field. Inputs for `description`, `metadata` and `backend` can stay blank because all three are optional. The `anthropic-version` header (a string) and the `anthropic-beta` header (an array) are listed as optional as well, and our HTTP client sets them in one place.

**Columns.** Creation returns a `BetaManagedAgentsBedrockMemoryStore` object, and the table mirrors its fields:

- Identity: `type` (always `"memory_store"`), `id`, `resource_arn`
- Content: `name`, `description`, `metadata`, `backend`
- History: `created_at`, `created_by`, `updated_at`, `archived_at`

**The `resource_arn` column.** Size it for 512 characters, the maximum, and allow nulls, since a store created without an ARN reports null. The value never changes, so we write it once. The column label should read "store ARN", because the field identifies the memory store itself and not an IAM role.

**Archive status.** We derive an "active" flag from `archived_at`, which is null until the store has been archived.

**Last-changed display.** The dashboard shows `updated_at` as the time the store last changed. Archiving counts here too: it sets `updated_at`, though only the first time. A report on recent edits therefore has to consult `archived_at` before treating a new `updated_at` as an edit.